**Avoiding duplicate text on screen after a resume**

A chat interface that prints every delta would show the opening of a paragraph twice when a paused Claude turn continues, because the unfinished block is streamed again from its start. The fix is to treat rendering and assembly separately. Rendering leaves out output that was shown earlier, while the code that builds the content block consumes all deltas without filtering. The Resumable Messages beta on the Claude API identifies the resent output with the marker `replayed: true`.